Four fields make up a `tool_use` content block, the form that Claude's tool call takes in a Claude Messages API response: `type`, `id`, `name` and `input`. The `type` is `"tool_use"`, `name` gives the tool being called, and `input` carries the arguments. In this call, `input` fills the required `city` property of `get_weather`:

```json
{
  "type": "tool_use",
  "id": "toolu_01T1x1fJ34qAmk2tNTrN7Up6",
  "name": "get_weather",
  "input": { "city": "San Francisco" }
}
```